**Q: If I cache a big document with Claude on Amazon Bedrock this morning, can I count on it still being cached this afternoon?**

Don't plan on that. The Claude Academy course "Claude with Amazon Bedrock" gives the prompt cache a lifespan of 5 minutes. Prompt caching, the feature that stores Claude's preprocessing work on an input for reuse by later requests, is therefore most beneficial when you make multiple requests with overlapping content within a short timeframe. An active conversation fits that pattern, and so does a workflow that asks several questions about one document in quick succession. Requests spaced hours apart fall outside the 5-minute lifespan.